Who enforces the floor? A coffee importer sells in lots of 100 bags or more, and its developer assumes that `minimum: 100` in the order schema is guaranteed once Claude replies.

With structured outputs, the Claude feature for responses that follow a JSON schema, most SDK helpers simplify the schema first. `minimum` is unsupported, so Claude gets a plain integer with `{minimum: 100}` in the description. The numeric check moves to the importer's side: the last transformation step validates the response against the original schema, with all its constraints, in the application's code.

That step is conditional, running only if the helper validates responses. The developer should confirm that the chosen helper does, because otherwise the helper never compares the value with 100. The Java SDK behaves differently, rejecting unsupported constraints locally and transforming nothing.